**`total_cost_usd` in the TypeScript Agent SDK**

`total_cost_usd` is a number on `SDKResultMessage`, the final result message of the TypeScript Agent SDK, and it reports cumulative estimated cost in US dollars. Its scope matches `modelUsage`, the per-model totals on the same message: the two cover the same model calls and reset at the same points. If a call resumes a session, the totals restored from that session's earlier calls are counted as well. The value is an estimate and is not a billing statement.

```typescript
if (message.type === "result") {
  console.log(message.total_cost_usd);
}
```